When an image has to fit a social platform or some other format, it can be resized and cropped from a Claude conversation, and the finished assets can then be downloaded and shared. The Claude marketplace listing calls this capability "Adapt assets for different channels". It belongs to the Adobe plugin named Adobe for Claude.